# Handling rules for Cloud KMS keys that protect Claude data

These rules are for engineers who administer Google Cloud KMS keys used by Claude as customer-managed encryption keys (CMEK).

**Rule 1: never include a CMEK key in a cleanup.** Once such a key is deleted, Anthropic has no way to recover the data it protected. The loss is the same whether the key is attached to a Claude Platform workspace or was added to a Claude Enterprise organization.

**Rule 2: treat the binding as permanent.** There is no route for moving a workspace to a different key first. A Claude Platform workspace keeps the key attached to it, with no removal and no replacement. A Claude Enterprise organization is bound in the same way from the moment its key is added.

**Rule 3: label existing keys with the update command.** When an existing key is chosen for CMEK, add the Anthropic organization label this way:

```bash
gcloud kms keys update <your-key-name> \
  --project=<your-project-id> \
  --location=<region> \
  --keyring=<your-keyring-name> \
  --update-labels=anthropic-org-<ORGANIZATION_UUID>=true
```

Labels that the key already carries survive this command. Write the organization ID in lowercase. The project, location, key ring and key name can all be read from the key's full resource name.

**Rule 4: keep audit logging on.** After a key is attached to a Claude Platform workspace and has taken effect, Anthropic's calls to it appear in the cloud provider's audit log. In Google Cloud, Cloud Logging records that use only if Cloud KMS Data Access audit logs (Data Read and Data Write) are enabled, and they are off by default.